After six months on Docker Compose, a podcast-transcription service is moving to Kubernetes. The engineer leading the move knows exactly which file held the forwarding settings before and cannot find its counterpart in the cluster.

The MCP tunnel proxy, part of MCP tunnels on Claude Platform (research preview, access by request), is the component that forwards incoming requests to upstream MCP servers. Where it gets its configuration depends on how it is deployed:

| Deployment | Configuration source |
| --- | --- |
| Compose | `/etc/mcp-gateway/config.yaml` |
| Helm | The rendered ConfigMap, populated from `gateway.config.*` |

Under Compose, the engineer had been maintaining `/etc/mcp-gateway/config.yaml`. Under Helm, the same proxy fields, such as `routes` and `log_level`, belong under `gateway.config.*`, and the proxy reads the ConfigMap rendered from those values.